# State and storage in Zoom Team Chat chatbots

State is the information that a chatbot keeps about a user from one request to the next. The Team Chat samples reference in the partner-built Zoom plugin for Claude distinguishes two approaches. Simple bots, as used in development, keep state in memory in a Map or Object. Production bots keep it in a database, with PostgreSQL, MongoDB and Redis named as options.

The simple version is one line:

```javascript
// Simple (development)
const userState = new Map();
```

The production version keeps the name `userState` but backs it with a database table called `user_state`:

```javascript
// Production
const userState = {
  async get(userId) {
    return await db.query('SELECT * FROM user_state WHERE user_id = $1', [userId]);
  },
  async set(userId, state) {
    return await db.query('INSERT INTO user_state (user_id, state) VALUES ($1, $2) ON CONFLICT (user_id) DO UPDATE SET state = $2', [userId, state]);
  }
};
```

Both methods are async. The `get` method selects by `user_id`. The `set` method performs an upsert: it inserts a row, and when the `user_id` conflicts with an existing row it updates the `state` column instead.

Two of Zoom's official samples are recommended for studying storage. The plugin's selection guide names unsplash-chatbot, an image search bot, for developers who want database patterns, need user preference storage or need to integrate external APIs. It names task-manager-sample for those who need complex state management, want to see production architecture, or want a full CRUD application, meaning one that creates, reads, updates and deletes its records.